A bioinformatics lab's pipeline helper reads and searches files all day, and the lab is happy to let that run freely. Only the shell worries them: approving every command by hand is too slow, while approving none feels reckless.

Claude Managed Agents offers the `auto` permission policy, under which the server evaluates each tool call and runs it, denies it or pauses for approval. It is written `{"type": "auto"}` and works wherever a `permission_policy` is accepted: in a toolset's `default_config` or in a single `configs` entry, on the agent toolset or an `mcp_toolset`, or on a custom tool. The lab can apply it to one tool:

```json
{
  "type": "agent_toolset_20260401",
  "configs": [
    { "name": "bash", "permission_policy": { "type": "auto" } },
    { "name": "web_fetch", "enabled": false },
    { "name": "web_search", "enabled": false }
  ]
}
```

Neither toolset kind defaults to `auto`, so it must be set explicitly. It is not a human checkpoint: calls judged safe run before anyone sees them.